Claude Skills in Claude for Teachers, Anthropic's free offering for US K-12 educators, come in two forms. Skills for lesson planning and for differentiation are already built in. Teachers can also customize their own Skills, such as a rubric or their report-card format, and Anthropic says that Claude then follows it every time.